A founder with a tight deadline is about to set up her own servers for a speech feature, and she has only asked her AI assistant to write the code, never whether the plan makes sense. Bedirhan Keskin faced the same choice while building Medkit, the patient simulator that won Anthropic's Built with Opus 4.7 Claude Code hackathon. His first instinct was to self-host Medkit's voice engine, but Claude suggested using a cloud provider to move faster.

His advice to other builders was to work with Claude as a thought partner, not just a coding agent. In his words: "What I value most about Claude is it's not just a code generator, but a thought partner helping me see options I'd otherwise miss." For the founder, that means discussing the hosting decision with Claude before asking for an implementation.